The night before a Code with Claude session, Dmitri, a mobile developer who rarely touches Python, wants his laptop ready and wants proof that it works.

The Building blocks code-along in Anthropic's `anthropics/cwc-workshops` repository has a one-time setup that needs Python 3.10 or newer. Dmitri clones the repository, enters the folder, creates and activates a virtual environment, installs the requirements, exports his API key and runs the check script:

```bash
git clone https://github.com/anthropics/cwc-workshops
cd cwc-workshops/building-blocks
python3 -m venv .venv && source .venv/bin/activate
pip install -r requirements.txt
export ANTHROPIC_API_KEY=<your workshop key>
python check.py
```

The proof comes from `check.py`, which should print three lines starting with `ok`. If something is wrong, the script tells him what to do. An `authentication_error` means the key isn't exported in the current shell, and an SDK that is too old is fixed with `pip install -U anthropic`.